**`tolerance_driver` and null `tolerance` in the claude-for-manufacturing geometry estimate**

`tolerance_driver` is a required boolean on each feature row of the geometry estimate contract in the claude-for-manufacturing plugin. It is true where the tolerance, not the geometry, decides the process; a reamed bore, a KC (key characteristic) and a flatness callout are the contract's examples. The neighboring `tolerance` field is recorded as read. It may be null only where the drawing gives none and no general note applies, and the feature is then listed on `unreadables`, the estimate's list of what could not be read.